A controller at a professional-services firm has one worry about handing monthly explanations to an AI: a plausible but made-up reason could slip into the package unnoticed. He asks what happens when the ledger doesn't show why a line moved.

The variance-commentary skill in the month-end-closer plugin of Anthropic's anthropics/financial-services repository covers this case directly. Claude first looks at the activity behind the line through the internal-gl MCP. When the driver, the one-sentence reason for the movement, isn't clear from that data, the skill tells Claude to write this text rather than invent one:

```
driver unclear — flag for controller
```

The wording directs the open question to his role. He can scan the Driver column for that phrase and investigate those lines himself before signing off on the close package.